A market researcher has built an agent that reads web pages and uploaded PDFs from strangers and summarizes them. His colleague suggests putting off containment work until next year, since the agent already has narrow permissions and its own identity. Anthropic's Zero Trust guide for AI agents disagrees. It says sandboxed execution "should be considered mandatory rather than aspirational" for agents that process web content, documents, or any other untrusted input. The reason it gives is that a sandbox constrains what a compromised agent can reach even within its own identity boundary. In practice, the guide's sandbox means running each agent in a container with restricted capabilities, using a runtime like gVisor for additional syscall filtering, and limiting mounted volumes and network access.